**Why an empty MCP allowlist still blocks personal plugins' tools**

An organization that sets `allowedMcpServers` in its Claude Code managed settings, even with nothing in it, stops personally installed plugins from registering tools. The refusal comes from the sec-default mod's `tool.register` hook, which turns away a `user`-tier caller by name for as long as that key is present. Callers from the organization's own `prepend` and `append` tiers skip the user tier. An early failure of the hook, before the call has been handed on, keeps the protection: `user`-tier callers are still turned away and all others skip that tier.